**Q: How much does the output of integration-management's `--init` change depending on what I feed it?**

Considerably. The integration-management skill, the post-closing M&A tracker in the corporate-legal plugin of Anthropic's claude-for-legal repository, sets out four cases. A full purchase agreement (PA) yields a complete workplan, the Required Consents with their deadlines, and the PA dates. Supplying a contract list along with the PA gives the full tracker plus the contract assignment tier list. With only a deal summary or to-do list, you get the standard workplan skeleton, and the Required Consents appear as placeholders. With no input at all, the result is a standard workplan scaffold, and the attorney fills in the consents and contract lists.